Webhook payloads, dashboard analytics and meeting participant reports are the three places where a developer can find the identifier that a web application attached to a user joining a Zoom meeting. That identifier is the tracking ID of the Zoom Meeting SDK for Web, and this list of locations comes from the Zoom plugin for Claude in Anthropic's knowledge-work-plugins GitHub repository.